The abbreviation list (10.3) in the clinical trial protocol template of Anthropic's anthropics/healthcare repository defines a number of safety and oversight terms. These include AE (Adverse Event), SAE (Serious Adverse Event), UP (Unanticipated Problem), DRE (Disease-Related Event), DSMB (Data Safety Monitoring Board), SMC (Safety Monitoring Committee), ISM (Independent Safety Monitor), IRB (Institutional Review Board), EC (Ethics Committee) and OHRP (Office for Human Research Protections).